**Q: Some Claude replies in my Go app contain text and some contain tool calls. What's the idiomatic way to tell the pieces apart?**

In the Anthropic Go SDK, `message.Content` is a list of content blocks, and `block.AsAny()` returns a block's concrete variant. When only text matters, a type assertion inside the loop is enough:

```go
for _, block := range message.Content {
	if textBlock, ok := block.AsAny().(anthropic.TextBlock); ok {
		fmt.Println(textBlock.Text)
	}
}
```

For mixed replies, use a type switch, where `anthropic.TextBlock` holds text and `anthropic.ToolUseBlock` holds a tool call:

```go
for _, block := range message.Content {
	switch block := block.AsAny().(type) {
	case anthropic.TextBlock:
		println(block.Text)
	case anthropic.ToolUseBlock:
		println(block.Name)
	}
}
```

Each case gives you the fields of that variant.